**Q: Previewing an HTML file over SSH in Claude Desktop's Code tab. The notice just says `Parts may be missing here` and my chart is blank. Are scripts blocked?**

Not in this case. When the notice above an SSH or WSL preview in the Browser pane says nothing about scripts, the scripts written in the file do run. What stays empty is a chart that loads its library from the web.

To see the full page, check the notice for an **Export** button. If it has one, select it and open the saved file in your own browser, where content from the web loads.